**How do I know Claude has switched to credits?**

*What indicator shows I'm on paid overage now?*

Look for the text "Now using credits." On a paid Claude plan (Pro, Max, or Ultra) with usage credits enabled, the notification that warned you about nearing your session or weekly limit is replaced with that message. The change happens once a request has actually gone through on usage credits, so the older warning may remain visible briefly until you send that request. From then on, your usage is charged to your usage credit balance at standard API rates, separately from your subscription, until you reach your monthly spend limit or the balance runs out with auto-reload off.